One blank remains in the key policy that a developer is preparing for a garden-layout planner:

```json
"StringEquals": {
  "kms:EncryptionContext:anthropic:compartment_uuid": ["<COMPARTMENT_UUID>"]
}
```

She nearly generates a random UUID for it. The value isn't hers to choose, though. In the sample policy for customer-managed encryption keys (CMEK) on Claude Platform on AWS, `<COMPARTMENT_UUID>` stands for the compartment ID of the workspace that will use the key.

She can read it in either of two places. In the Claude Console, she opens the Data retention page (https://platform.claude.com/data-controls/retention), picks the workspace from the dropdown menu at the top, and copies **Compartment ID** from under **Encryption key**. Through the API, the Get Workspace endpoint returns the same value in the `compartment_id` field. This identifier is different from the workspace ID, which starts with `wrkspc_`.